**Q: So Claude's model lines in the API are haiku, sonnet and opus. Safe to hard-code those three?**

That list is incomplete. In the Claude Models API, the `ModelLine` type names a Claude model line, and it takes one of five string values:

- `"haiku"`
- `"sonnet"`
- `"opus"`
- `"fable"`
- `"mythos"`

An enum with three entries would miss `"fable"` and `"mythos"`. Hard-coding all five is not final either, since more lines may be added to `ModelLine` as new values. Code that branches on a model's line should include a fallback for a value it does not recognize.